Users of a woodworking cut-list chat noticed something after an update: the assistant rarely says "my earlier measurement was wrong" anymore. The update moved it to Claude Fable 5.2 and kept two system prompt sentences telling the model to consider its previous answer finished and think only about the new message.

Those are the "treat that answer as done" lines that Anthropic offers for Claude Opus 5.5 chat system prompts. In Anthropic's testing at `high` effort, they reduced Claude Fable 5.2's thinking on follow-up questions. The model also became far less likely to point out mistakes in its earlier answers.

A wrong measurement wastes lumber, so this product wants the model to keep re-examining what it said, and the lines should come out. For other products, test whether Claude Fable 5.2 still flags its own mistakes before adopting them.